# Worked example: one month of traffic priced on four Claude models

An application consumes 50 MTok of input and 10 MTok of output each month (MTok means one million tokens). The arithmetic below assumes equal token counts on every model.

| Model | Input / output per MTok | Monthly total |
| --- | --- | --- |
| Claude Fable 5.2 | $8 / $40 | $800 |
| Claude Opus 5.5 | $4 / $20 | $400 |
| Claude Sonnet 5.6 | $2 / $10 | $200 |
| Claude Haiku 5.5 | From $0.10 / $0.50 | From $10 |

All four share a 1M-token context window and a 128K maximum output.

**Batch and fast mode.** Moving the Claude Opus 5.5 traffic to the Batch API halves input and output prices, so $400 becomes $200. Fast mode moves the bill the other way, with premium pricing for faster output.

**Prompt caching.** Suppose 40 of the 50 input MTok on Claude Opus 5.5 are read from the prompt cache. At $0.20 per MTok those reads cost $8 instead of $160. Writing to the cache is charged separately: $5 per MTok for a 5-minute write or $8 per MTok for a 1-hour write. Prompts shorter than 512 tokens can't be cached on this model.

**Reads on other models.** The read price is a model-specific share of base input. It is 2.5% on Claude Fable 5.2, Fable 5.1, Mythos 5.2 and Mythos 5.1. It is 5% on Claude Opus 5.6, Opus 5.5, Sonnet 5.6 and Sonnet 5.5, and 10% on other models. Claude Fable 5.2 therefore reads at 2.5% of $8, which is $0.20, the same as Claude Opus 5.5 despite an input price twice as high.